**Q: Running Claude Code in VS Code with sandboxing on, `/ship` tells me it "didn't commit or push anything". How do I still get a pull request out of this?**

In VS Code and in the Desktop app, `/ship` can report `didn't commit or push anything`, and the causes in those two places also include having sandboxing turned on and some hooks. When one of those is the reason, do the git work by hand: commit on a branch other than the default branch, and open the pull request yourself. After that, run `/ship` again with the same arguments as before. If the message gives a different reason, such as a public repository or a file name that suggests secrets, take the step for that case and then rerun `/ship`.